A training coordinator at a retail chain has scheduled a Claude workshop for Thursday. On Monday, finance signed up online and sent the payment from the company's bank, yet on Tuesday the plan still isn't active.

This delay is expected on a self-serve Claude Enterprise plan paid by ACH bank transfer. When an organization chooses ACH as its payment method, Anthropic doesn't activate the plan until it has received the payment, and that can take up to five business days. A transfer sent on Monday may therefore not arrive before a Thursday session. Anyone planning a launch around an ACH purchase should allow for the full five business days between sending the funds and the first day of use. Credit card and debit card are the other payment methods offered at signup.